T-Mobile's expansion of Claude across its software engineering teams, and Claude's growing role throughout the company's software development lifecycle, were the subject of an Anthropic article on claude.com. Dated December 17, 2026, filed under Enterprise and listing Claude Code as its product, the piece carried the title "How T-Mobile uses Claude to reimagine the customer experience."